**High-traffic endpoint, request every few seconds, same system prompt. Any upside to `ttl: "1h"`?**

None for that traffic on the Claude API. Each request that reads a prompt cache entry resets its timer at no added cost, so requests sharing a prefix and starting less than 5 minutes apart keep a 5-minute entry warm indefinitely. All the 1-hour TTL (time-to-live) would change is the write price: 2× base input price, compared with 1.25× for the 5-minute TTL.

Keep the default, which is strictly cheaper here:

```json
"system": [
  {"type": "text", "text": "<large shared prompt>", "cache_control": {"type": "ephemeral"}}
]
```

Agent loops fit the same case provided their turns generate in well under 5 minutes, because generation time counts against the entry's lifetime.